`scorecard.json` is the session output that each analyst agent writes in The Research Desk, a Claude Managed Agents workshop app that runs one analyst per ticker. The app's server downloads these files, validates them and tabulates them, and the web console offers a scorecards table plus CSV. Separately, the weekly desk memo is built on the Deployments feature, which the workshop's README labels a research preview.